`IZoomVideoSDKRawDataPipeDelegate` is the interface that an app implements to receive raw YUV frames in the Zoom Video SDK for Windows. It has two callbacks to override: `onRawDataFrameReceived(YUVRawDataI420* data)` processes a frame, and `onRawDataStatusChanged(RawDataStatus status)` handles on/off changes. The Zoom plugin's Windows API reference shows this skeleton:

```cpp
class MyVideoRenderer : public IZoomVideoSDKRawDataPipeDelegate {
    void onRawDataFrameReceived(YUVRawDataI420* data) override {
        // Process frame
    }
    void onRawDataStatusChanged(RawDataStatus status) override {
        // Handle on/off
    }
};
```